# The List Skills endpoint of the Claude API

The Claude API returns skills through its List Skills endpoint, `GET /v1/skills`. The result is paginated: one call delivers one page of skills, and further calls fetch the rest.

**Page size.** The optional `limit` query parameter is a number that controls how many skills come back per page. Values from 1 to 1000 are allowed. A request that omits `limit` gets pages of 20.

**Origin.** Skills are either created by users or created by Anthropic, and the optional `source` query parameter selects between them. With `source=custom`, only user-created skills are returned. With `source=anthropic`, only Anthropic-created skills are returned. For example, `GET /v1/skills?source=custom&limit=100` asks for user-created skills in pages of 100.

**What a skill looks like.** Each entry in the response's `data` array is a Skill object. An example 200 response reads:

```json
{
  "data": [
    {
      "id": "skill_01JAbcdefghijklmnopqrstuvw",
      "created_at": "2024-10-30T23:58:27.427722Z",
      "display_name": "display_name",
      "latest_version_id": "latest_version_id",
      "source": {
        "type": "custom"
      },
      "type": "skill",
      "updated_at": "2024-10-30T23:58:27.427722Z"
    }
  ],
  "next_page": "next_page"
}
```

Seven fields appear on this example skill: `id`, `created_at`, `display_name`, `latest_version_id`, `source`, `type` and `updated_at`. The `type` value is `"skill"`. The word `source` has two shapes that are easy to confuse. In the request it is a plain string such as `custom`, while on the returned Skill object it is a nested object such as `{"type": "custom"}`.